**One workspace per tenant worked on the Claude API. Same pattern on Google Cloud?**

*Our agents run untrusted code for different tenants in self-hosted sandboxes. Each tenant has its own workspace and environment today, and we're porting to Claude Models on Google Cloud (Anthropic managed).*

Go one level up: use a separate Google Cloud project for each untrusted workload.

Your current layout for Claude Managed Agents (beta) relies on the environment service key, which is scoped to one environment's work queue. On Claude Models on Google Cloud (Anthropic managed), the worker uses the platform's credentials instead, and its IAM role applies to every workspace in the project. Per-tenant workspaces sharing one project would not limit what the worker can reach. In each project, also run tool calls where they can't reach the worker's cloud credentials or the cloud metadata server.